Knowing what to build and sticking with it is, in Anthropic's view, the founder's edge when anyone can build. On that premise, Anthropic gave a stage to founders and technical leaders from startups built on Claude, who covered their judgement calls, their bets, and how they got from prototype to first revenue. It was the Founder stage at Code with Claude London: Extended, on 20 May 2026.